**Handling orders, payments and refunds through Claude**

For orders, Claude can be given the tools `create_order`, `get_order` and `get_order_extended`. Payment lookups are named `get_payment_by_id`, `get_payments_for_an_order` and `get_payment_modes`, while refunds have the pair `create_refund` and `get_refund`. These eight tools come with the connector that links Claude to Cashfree, which the Claude marketplace lists under the name Cashfree.